**Q: Our Claude Desktop devices are on the `staggered` channel, and I'd like to warn staff before a new version lands. Is there any way to predict what's coming?**

You can usually tell a week ahead. Anthropic aims to move `staggered`, the slower release channel, every Thursday to the newest `stable` release that has been out for at least a week. That is usually the release that the Claude Desktop changelog dates to the Thursday before, so looking up that entry shows the likely next version in time to tell your users.

Treat this weekly pattern as a guide only. Anthropic may choose another day or another release, for example because of a critical security fix.